A hedge fund associate complains that automated company write-ups merely recap last quarter and say things like "strong revenue growth" without committing to anything. The earnings-preview-single skill of the S&P Global plugin instructs Claude differently. Its guideline is "Take a view", with the explanation that the document is an earnings preview and not a summary. Claude is to state what it expects, what matters and why, and to be opinionated while backing each opinion with data. A companion guideline demands specific numbers. The skill contrasts "$52.4B revenue, up 5.2% y/y" with the vague phrase "strong revenue growth" and asks for the first kind. The associate should therefore find stated expectations for the upcoming results, each supported by figures.